**Q: Debugging a federated auth attempt. How do I correlate the compliance record with the API request, and see what it touched?**

Two optional fields on the `platform_federated_authentication` activity in the Claude Compliance API feed (`GET /v1/compliance/activities`) answer this. `request_id` is the Anthropic API request identifier provided for correlation, for example "req_01HXZ4K7M9P2QR5T8V6W3Y1N0B". It may be null.

`resources` is an array listing the resources involved in the exchange. Every entry is an object with two strings: `type`, the kind of resource, and `id`, the identifier of that resource. Keep `request_id` distinct from the activity's own top-level `id` and from the `id` values inside `resources`, which are separate fields.